# Handing off from a Java or PHP script to a person when EFS workspace creation needs the Console

Scripts can create most of a customer-linked workspace through the Claude Platform Admin API, but one response moves the job to a human. This applies to workspaces with Enterprise Frontier Safeguards (EFS) for customers who hold their own Amazon S3 or Google Cloud Storage bucket.

When the create-workspace request returns `baa_confirmation_required`, the workspace has to be created in the Claude Console instead. A useful script prints a handoff note with the values it was about to send, so that the admin can match them to what appears under **Create workspace** on the Workspaces page.

| Java field | PHP field | What the admin selects in the Console |
| --- | --- | --- |
| `userProfileId` | `userProfileID` | **Use this workspace exclusively for one of your customers** |
| `safeguardsStorage` and `transcriptsStorage` | `safeguardsStorage` and `transcriptsStorage` | The customer's bucket, for both storage settings |
| `externalKeyId` | `externalKeyID` | The customer's key, if there is one |

The admin also selects **Enterprise Frontier Safeguards**, so the note should list that choice explicitly.

If a shared tool reads field names from both codebases to build the note, account for the spelling. The storage fields are identical in Java and PHP, while the two ID fields end in `Id` for Java and `ID` for PHP.

Add two warnings at the bottom of the note, since they hold in the Console as they do in the API. The customer chosen for the workspace can't be swapped or removed later, and attaching a key is permanent.